**Keeping downloads from SSH hosts and WSL limited**

A third-party Claude Desktop deployment configured through a script-installed file must state `limited` in that file to keep Code's file downloads from SSH hosts and WSL restricted. Left unset, every file type except the blocked ones is allowed. Deployments with device policy for the app, a configuration server, Admin Console or managed Claude Code settings stay `limited` already. The setting is `remoteFileDownloads`, in beta, and v6.6395.0 changed its unset behavior on 2026-11-17.